Two routes are open to the developer of a warehouse inventory assistant. She has a working eval and a shortlist of cost levers from a Claude API review, but she suspects the list may have missed something.

One route stays inside `/claude-api cost-optimize`: its validation step measures the shortlisted levers against the eval, one change at a time, keeping or reverting each. The other route is the hillclimb command:

```
/claude-api hillclimb
```

Given the goal "Cut cost per request", it runs its own search. The first route tests candidates she has already identified, and the second suits her suspicion that other savings exist. Both depend on the project having an eval. A project without one can build it first with `/claude-api build-eval`.